A `github_repository` resource in Claude Managed Agents (beta) has three required fields. `type` must be `"github_repository"`. `url` holds the GitHub repository URL. `authorization_token` holds a GitHub Personal Access Token with access to that repository, and its value is never echoed in API responses. A minimal entry for a session's `resources` array looks like this in TypeScript:

```ts
{
  type: 'github_repository',
  url: 'https://github.com/owner/repo',
  authorization_token: process.env.GITHUB_TOKEN,
}
```